**Can nudging the executor to call the advisor at turn 2 make results worse, or is it harmless at worst?**

It isn't always harmless. Anthropic tested a turn-2 nudge (a user message reminding the executor model to consult the advisor model) with the beta advisor tool, and the outcome varied by workload.

Where the executor's first advisor call normally arrived at turn 7 or later, the nudge correlated with task performance falling by 3 to 4 percentage points. On a browse workload whose baseline call rate was 86 percent, the nudge increased advisor use and task performance didn't suffer.

Before enabling the reminder, measure when your executor first calls the advisor unprompted. If it reliably starts calling at some turn, schedule the nudge for a later turn than that.